**Q: Job IDs seem like an internal detail of my queue. Is there any reason to expose them to Claude in an async tool's first reply?**

**A:** There is, as soon as another of your tools accepts such an ID. Suppose that you offer `stop_sync`, a custom tool that cancels background work by job ID. Claude needs the ID to call it, so put it in the `content` of the running result, the `tool_result` with `status: "running"` that makes a call async on the Claude Messages API:

```json
{ "type": "tool_result", "tool_use_id": "toolu_01", "status": "running", "content": "The sync is still running. Job ID: sync-77." }
```

With several calls running at once, repeat the ID in each late result too.